**I figured that if Claude can't tell what sensitivity label a deck has, it just goes ahead and helps. Is that right?**

No, it does the opposite. When an organization on an Enterprise plan has turned on blocking of Microsoft Purview sensitivity labels, Claude for PowerPoint (the PowerPoint add-in) treats an unreadable label as a reason to stop. If Claude cannot read the presentation's label, it does not work with that presentation at all, which is the same outcome as for a deck whose label is on the blocked list. This behavior belongs to the label-blocking feature, which is available on Enterprise plans, and it applies while blocking is on.